**The `run_deploy` stand-in and its sleep time**

`run_deploy` is the placeholder for real deployment code in the Python async tools tutorial for Claude Managed Agents (beta). It sleeps for 2 seconds, so it can finish before the agent (`claude-opus-5-6` in the tutorial) writes the release note draft that you requested during the deploy. A 60-second sleep gives the draft time to arrive first:

```python
def run_deploy(tool_input: dict[str, object]) -> str:
    time.sleep(60)
    if "branch" not in tool_input:
        raise ValueError("branch is required")
    return "Deployed to staging."
```

After this edit, run the program again with a new session.